**Glossary: Claude Managed Agents terms for Messages API developers**

Claude Managed Agents (beta) has its own vocabulary. Each entry below names the part of a hand-written Messages API loop that the term corresponds to.

**Session.** The server-side holder of conversation history. A Messages API loop keeps a history array in the client and passes it back on every turn. With a session, the client no longer does that.

**Event.** The unit of communication with a session. The client sends events and receives events instead of resubmitting the conversation.

**Session sandbox.** The place where code execution, file operations, and bash are handled. Developers who run their own Messages API loop have to provision a sandbox themselves for any code that the agent generates.

**Built-in tool.** A tool that runs automatically inside the sandbox. It needs none of the Messages API routine of iterating `tool_use` content blocks, running each tool, and looping back with `tool_result` messages.

**`agent.custom_tool_use`.** The event through which the client handles custom tools, which are the only tools left for the client to handle.

**`session.status_idle`.** The event that a session emits when the agent has nothing more to do. In a Messages API loop the developer makes that decision, for example by breaking when `stop_reason` equals `"end_turn"`.

**Injected context.** Information that you supply to the agent. Three routes exist: the system prompt, file resources, and skills.